Managing relationships and closing deals faster, without switching tools, is the goal that a Claude marketplace listing gives for connecting a customer relationship management (CRM) system to Claude. The listing is for Attio. It presents the Attio integration as a way to make the CRM "a seamless part" of the user's AI workflow, and it names those outcomes as the reason for doing so.